**Q: My instinct is that the safest way to verify someone making a data subject request is to demand as much documentation as possible. Does Anthropic's compliance-check skill agree?**

A: It doesn't. The compliance-check skill in Anthropic's Legal Productivity Plugin says to confirm that the requester is who they claim to be, but to do so with reasonable verification measures proportionate to the sensitivity of the data. It adds the instruction "Do not require excessive documentation." The level of checking is therefore tied to how sensitive the personal data is. Identity verification is the third of the skill's four intake steps, coming just before the request is logged. The skill supports legal workflows and is not legal advice.